**Rendering reasoning first and the reply second in a stream**

To put a digest of Claude's reasoning on screen while it streams in, with the final reply following, a Claude API application requests summarized thinking and sorts content blocks by `type`. The summary is in `thinking` blocks and the answer is in `text` blocks. Many models default `display` to `"omitted"`, which yields no summary text, so the request sets `"summarized"`. The stream should stay open with Claude Opus 5.6 and Claude Sonnet 5.6, whose summaries come only once reasoning has finished. Anthropic demonstrates the pattern in its example "Streaming thinking summaries".